Code that looks for `webinar_uuid` in the webhook announcing a webinar's Zoom RTMS media stream is reading the wrong field. The Zoom plugin for Claude (anthropics/knowledge-work-plugins) notes that webinars are identified exactly as meetings are, by `meeting_uuid`. Only one of the three products changes the name: a Video SDK session's payload has `rtms_stream_id`, `server_urls` and `signature`, and its identifier is `session_id`.